Wei runs a large migration in which Claude Code hands work to helpers, and he scrolls through the transcript to learn who started, who finished and which tasks closed.

Hooks, the commands that Claude Code runs automatically at lifecycle events, can build that timeline. Five events cover subagents (helpers that run tasks in isolated contexts), tasks and agent teams:

- `SubagentStart`: a subagent is spawned.
- `SubagentStop`: a subagent finishes.
- `TaskCreated`: a task is being created via `TaskCreate`.
- `TaskCompleted`: a task is being marked as completed.
- `TeammateIdle`: an agent team teammate is about to go idle.

Each name is a key inside the single `hooks` object of a settings file. Event data arrives as JSON on stdin, so Wei can save it as is:

```json
{
  "hooks": {
    "SubagentStop": [
      { "hooks": [{ "type": "command", "command": "jq -c . >> ~/migration.log" }] }
    ]
  }
}
```